A karaoke app's lyric-timing agent has a spending cap and restricted tools, so its developer feels safe replacing a licensing partner's Claude API key in a sandbox script with the company's own key. That swap is the wrong fix in a Claude Managed Agents (beta) `limited` cloud sandbox. The agent's tool settings, approvals and budget do not apply to calls that sandbox code makes with an API key or access token from the session's organization, the one that runs the session.

Adding the partner to the trusted organizations list, which lets its credentials work in your sandboxes, leaves the same gap: none of those three controls apply. Such calls also follow the partner's data retention, encryption and region settings.

The developer moves the call out. The agent needs the result mid-session, so it comes from a narrow custom tool that the application runs and whose input it checks.